`com.anthropic.client.AnthropicClient` and `com.anthropic.client.okhttp.AnthropicOkHttpClient` are the two imports for setting up a client in the Anthropic SDK for Java. The first is the type of the client that calls the Claude API. The second is the class whose `fromEnv()` method creates that client, configured using the `ANTHROPIC_API_KEY` environment variable.

```java
import com.anthropic.client.AnthropicClient;
import com.anthropic.client.okhttp.AnthropicOkHttpClient;

AnthropicClient client = AnthropicOkHttpClient.fromEnv();
```